A game developer adding Zoom meetings to a Windows desktop tool can't get her project to compile. Visual Studio first complains about `uint32_t` and `AudioType`, and then it reports that one of her listener classes is abstract.

The zoom-meeting-sdk-windows skill in the partner-built Zoom plugin for Claude treats these as two separate problems, both on its list of the most critical issues from real debugging. It attributes build errors like the first to dependencies among the Zoom Windows Meeting SDK headers, advises fixing the include order, and points to `troubleshooting/build-errors.md`.

It attributes abstract class errors to virtual methods that have not been implemented, and the fix is to implement all of them. The skill's interface methods reference, `references/interface-methods.md`, lists the required virtual methods as 6 auth methods plus 9 meeting methods.